**I fixed what `thread_unsupported_request` complained about and immediately got the same code for something else. Shouldn't the first error have listed everything?**

No. When a request hits several unsupported conditions at once, the Claude API names only one of them, so you may uncover the problems one at a time. This 400 error belongs to message threads (beta header `message-threads-2026-08-12`), which keep the conversation on the server between turns. It signals that the request relies on a feature, or your organization has a setting, that threads can't work with.

Either take the offending feature out of the request, or drop the `thread` parameter and send the full conversation. Most unsupported thread requests are rejected with this code, but not all of them, so don't treat it as the only possible failure.